Henrik, who writes data import scripts for a regional library system, got an automated review that proved a bug in one file but produced no fix that held up. He pushed a commit touching only a different file, and the comment about the bug reads exactly as it did before.

That is how the pull request review crew from anthropics/claude-quickstarts handles later pushes. The patcher is the crew's agent that writes fixes for proven bugs. A finding whose fix did not stand goes back to the patcher only when its file changed since the last review. Otherwise the comment keeps what the patcher said before. Henrik's commit left the buggy file alone, so the earlier text stayed. Once a push changes that file, the finding returns to the patcher.